**When a team's templates differ from an installed Claude Cowork plugin**

Teams have their own templates, definitions and steps, and a freshly installed package of skills may not reflect them. The gap exists because plugins from the Anthropic marketplace are written around a generic form of each workflow. Claude Cowork treats them as solid defaults, and customization is the way to close the gap: it works on any plugin that has been installed.